**Q: Headline numbers for Claude's dynamic filtering?**

A: Anthropic reported an average performance improvement of 11% with 24% fewer input tokens. The figures, published February 17, 2026, come from Anthropic's own evaluation of web search on Claude Sonnet 4.6 and Opus 4.6, run with and without dynamic filtering and with no other tools enabled. The average covers two benchmarks, BrowseComp and DeepsearchQA. Dynamic filtering is the feature of Anthropic's web search and web fetch tools in which Claude writes and runs code to filter search results before loading them into context.